The `Authorization` header carries the API key in the reference example for Get Current Organization, the beta Claude API endpoint at `GET /v1/organizations/me`. Its value is the word `Bearer` followed by the key, which passes the key as a bearer token. In the example the key comes from the shell variable `ANTHROPIC_API_KEY`:

```bash
curl https://api.anthropic.com/v1/organizations/me \
    -H 'anthropic-version: 2026-10-21' \
    -H "Authorization: Bearer $ANTHROPIC_API_KEY"
```